**Two ways to fix a skill: rigid patching and explained reasoning**

When a user complains about a test output, the author of a skill can respond in two broad ways. Skill-creator, the skill-building skill in Anthropic's claude-plugins-official repository, steers Claude away from the first and toward the second.

| | Rigid patching | Explained reasoning |
|---|---|---|
| Target | The handful of examples under review | The very many prompts the skill is meant to serve |
| Response to a stubborn issue | Fiddly, overfitted changes or oppressively constrictive MUSTs | Different metaphors or different patterns of working |
| Wording | ALWAYS or NEVER in all caps, very rigid structures | The reason behind each request |

The case against the left column starts from purpose. Working with a few familiar examples is a way to move faster, and skill-creator says a skill that works only for those examples is useless. Trying another metaphor or working pattern is relatively cheap.

The case for the right column rests on skill-creator's view of current models: today's LLMs are smart, have good theory of mind, and can go beyond rote instructions given a good harness. Capitalized absolutes and rigid structures are therefore a "yellow flag". If possible, Claude is to reframe them and explain the reasoning so the model sees why the request matters, an approach that skill-creator calls "more humane, powerful, and effective".

Explaining a reason requires knowing it. Even with terse or frustrated feedback, Claude is asked to grasp the task and why the user wrote what they did, then transmit that into the instructions. Skill-creator adds that thinking time is not the blocker, and suggests that Claude draft a revision, return to it with fresh eyes, and try to get into the user's head.